All the cells in a master's student's project came from one batch, and he wants to pick the most variable genes without altering the matrix that the model will read. For single-batch data, the data preparation reference in the scvi-tools skill of Anthropic's Bio-Research plugin does the work on a copy. That copy is normalized for highly variable gene (HVG) selection only, to a target sum of `1e4`, and then log-transformed. Genes are selected with `flavor="seurat"` or, alternatively, `"cell_ranger"`. The `highly_variable` annotation is then transferred back to the original AnnData object, whose values are left as they were.

```python
adata_hvg = adata.copy()
sc.pp.normalize_total(adata_hvg, target_sum=1e4)
sc.pp.log1p(adata_hvg)

sc.pp.highly_variable_genes(
    adata_hvg,
    n_top_genes=2000,
    flavor="seurat"  # or "cell_ranger"
)

adata.var['highly_variable'] = adata_hvg.var['highly_variable']
```